# Troubleshooting `initial_events` on Managed Agents session creation

This entry covers Claude Managed Agents (beta). A session is an agent instance in an environment, and `initial_events` is the optional list of events passed when creating it (`initialEvents` in Java and PHP, `InitialEvents` in C# and Go).

## The request returns 400

Check the list for these conditions:

- It has more than one `user.define_outcome` event.
- A `user.define_outcome` event lacks a `rubric`.
- File-sourced `document` content blocks number more than 100, counted across all events together.

## The request returns 413

The request body is over 32 MB.

## An event type is refused

Only `user.message` and `user.define_outcome` are valid. At creation the agent hasn't taken a turn, so `user.tool_confirmation`, `user.tool_result` and `user.custom_tool_result` have nothing to respond to, and `user.interrupt` has nothing to stop. A list copied from a scheduled deployment may contain `system.message`, which sessions don't accept in this field.

## One event was bad and no session exists

That is the expected result. Validation is all-or-nothing, so a single failing event rejects the entire request. Fix the event and send the full create request again.

## An event's content is rejected

Seeded events follow the same per-event content rules as the send events endpoint. They are handled exactly as if posted there immediately after creation: each is validated, given a server-assigned ID and persisted in list order before the response returns. For `user.define_outcome`, the conditions match those for sending it to an existing session.

## The session was created but no work started

Look at whether the list was empty. An empty list equals omitting the field, so a user event must still be sent. Only a non-empty list starts the agent loop and creates the session in `running`.